One question settles how to define an agent in Claude Managed Agents: will a person maintain the configuration, or does a program need to provision it? A system prompt and tool list that engineers revise over time are best kept in version-controlled files and synced using the `ant` CLI command `ant apply`. When the definition has to be produced by code, the SDK offers the equivalent operation, `agents.create()`, which should run as a setup step with its ID saved afterward.